**Q: First time building a coding assistant on the Claude API. How do I get it to say what it's about to do before it touches anything?**

Ask for that in the system prompt. In agentic coding, where the model works through a task by calling tools, Claude Opus 5.6 can start making calls before it tells the user its plan. This text gets the plan first:

```text
Before you start, tell the user in a sentence or two what you plan to do. While you work, give the user a short update alongside your next tool call whenever you start a major new part of the work, change your plan, or launch something slow.
```

Expect about 10 percent more output tokens, based on Anthropic's testing.